The pager has woken a reliability engineer at an online retailer three times this week. She wants to know whether software could sort incoming alerts and fix problems without waiting for her each time.

Automating incident response is one of the uses named in Anthropic's guide on scaling agentic coding. According to the guide, Site Reliability and DevOps teams can use agentic coding tools to build custom agents that automatically triage and resolve on-call incidents. Agentic coding tools are AI systems that act as autonomous coding agents, able to understand context, plan approaches, and execute entire coding tasks with minimal human oversight.

Two details matter for her. The agents are custom, meaning her team would build them. The guide's claim also covers both stages she cares about: triage, the sorting of incidents, and resolution, the fixing of them.